**Pointing a Helm-installed tunnel at the company proxy**

A video streaming company runs an MCP tunnel for Claude Enterprise on Kubernetes, installed with Helm and synced by Argo CD. It serves a catalog-metadata MCP server. The network team announces that outbound traffic will soon have to pass through a central proxy, and the operator needs to update the running stack.

The setup component and the tunnel client can both use an HTTP forward proxy. Because the stack is running under Argo CD, the operator first turns off automated sync and leaves it off until the result is verified. Then she merges these values into `values.yaml`:

```yaml
setup:
  extraEnv:
    - {name: HTTPS_PROXY, value: "http://proxy.example.corp:3128"}
tunnel:
  client:
    extraEnv:
      - {name: HTTPS_PROXY, value: "http://proxy.example.corp:3128"}
```

Existing keys are reused. If the file already has a `tunnel` key, the `client.extraEnv` entry goes under it.